**Q: What's the beta header value for resuming turns, and is the feature generally available anywhere?**

The beta header for Resumable Messages is:

```
resumption-2026-10-08
```

The feature is in beta on every platform that supports it. That covers the Claude API, Claude Platform on AWS, Microsoft Foundry, and both forms of Claude Models on Google Cloud, the Anthropic managed one and the Google managed one.

Amazon Bedrock and Amazon Bedrock (bedrock-runtime) have it in beta as well, with restrictions. Neither offers it in AWS GovCloud, and bedrock-runtime supports it through InvokeModel only, not Converse.